A customer support bot for a bike rental company consults a second model when a case gets tricky. The guidance it gets back runs to many paragraphs, although a few lines would do. Customers wait longer, output costs climb, and the developer's plea to "keep it brief" is not a hard limit.

The Claude API's advisor tool, through which Claude consults an advisor model, has accepted a `max_tokens` parameter since June 2, 2026. It caps the advisor model's output for each call. For workloads that don't need full-length advisor responses, this reduces latency and output token cost.

Placement matters: the parameter is `tools[].max_tokens`, set on the advisor tool's definition in the `tools` array. The developer adds a field like this to that definition, where the number is only an example value:

```json
"max_tokens": 1024
```